# Four rules that are stricter, or looser, than they look

Operators of the Claude Enterprise MCP tunnel stack often assume that configuration is additive and that a mistake stops a deployment. Four rules show where those assumptions hold and where they fail.

**Strict: unknown keys.** The stack's `mcp-proxy` component does not start if its configuration contains a key that it doesn't recognize, so a misspelled field name stops it. The smallest valid configuration holds just `routes`. That field has no default and maps each route name to a `scheme://host:port` value with no path.

**Loose: repeated keys.** Helm is more forgiving, to your cost. If `values.yaml` contains the same key twice, Helm uses the last block, discards the earlier one and prints no warning. Run `helm show values` with the chart address to see every value that the chart offers, and write each key once.

**Replacing: the address list.** `upstream.allowed_ips` names the IPv4 addresses or ranges that `mcp-proxy` may connect to. Left unset, it covers `10.0.0.0/8`, `172.16.0.0/12` and `192.168.0.0/16`. The list below does not extend those three ranges; it leaves the proxy with one range:

```yaml
upstream:
  allowed_ips:
    - 100.64.12.0/22
```

**Conditional: the egress policy.** Setting `networkPolicy.egress.enabled: true` in the Helm values restricts the tunnel pods' outbound traffic only when the cluster's network plugin enforces NetworkPolicy. The list `networkPolicy.egress.mcpServers` also changes meaning with its first entry. Empty, it permits every pod in the release's namespace. After one entry, that default is gone, and each MCP server that you route to must appear in the list, including servers in the same namespace.